On his first day reviewing the Anthropic SDK for Python, Yusuf drafts three comments: a client's copying method skips one constructor argument, two docstrings share the same argument descriptions, and a docstring sample imports the package by name. He checks whether to post them.

The repository's own rules in `REVIEW.md` of anthropics/anthropic-sdk-python put these on the don't-report list. A platform client constructor argument left out of `copy()` is not reported when `__init__` only uses it to derive another argument, such as `base_url`. An `Args:` section in an `__init__` docstring that repeats the async twin's `__init__` is not reported. Neither is `from anthropic` in a docstring's example code.

Yusuf deletes the last two comments. For the first, he reads `__init__`, confirms that the argument serves only to derive `base_url`, and deletes that one as well.